The trace viewer for a telescope buying advisor on `claude-opus-5-6` shows output from code runs mixed in with online lookups, and the developer wants to nest each lookup under the run that made it.

This is dynamic filtering, in which Claude writes and runs code that filters web search results before they reach the context window. It comes with `web_search_20260209` and later versions, on Claude 4.6 and later models and Claude Mythos Preview. Microsoft Foundry and Claude Models on Google Cloud (Google managed) offer only the basic tool without it.

Unlike a direct search, such a response also contains the code execution tool's result blocks. Each nested `server_tool_use` and `web_search_tool_result` pair carries a `caller` field identifying the code execution call that ran the search, so the viewer can group by `caller`. On `web_search_20260318` or later, `"response_inclusion": "excluded"` drops pairs that a completed code execution call consumed.